Access, change management and operations are the subjects of five pre-built SOX test steps that Claude can provide for IT controls. Two concern access: the provisioning and de-provisioning of users, and reviews of privileged access. One covers approval and testing in change management. The last two address batch job monitoring with exception handling, and backup and recovery procedures. These steps form the ITGC (IT general controls) test template in the sox-testing skill of the finance plugin, published in Anthropic's knowledge-work-plugins GitHub repository. Before audit use, qualified financial professionals should review the resulting workpapers.